On a seat-based Enterprise plan, usage covered by seats is missing from both cost figures in a Usage and Cost Analytics API row. That holds for the discounted figure, `amount`, and equally for the figure at list prices. A Claude Enterprise organization that wants to see what a claude.ai project's cost comes to at list prices, in the beta report by project and project tag, reads the field named `list_amount`.